**My table of Compliance API local session messages has `model` as NOT NULL. Inserts fail constantly. Bad data?**

The data is correct, and the column should be nullable. On this Claude Enterprise endpoint, `model` names the model that served a turn only on assistant turns captured from the Claude API, with a value such as `claude-opus-5-6`.

It is `null` on every `user` message. It is also `null` on any assistant message whose `provenance` is set, which is the field that marks exceptions to verified capture. History asserted by the client and synthetic markers generated by the endpoint were not produced by a model, and for unavailable content the serving model is unknown.